**Act on its own** is an option that a developer selects for Claude's PR Steward, the feature that pushes fixes to GitHub pull requests. It matters in a repository set to **Manual (@claude steward)**, where PR Steward otherwise starts when a person with write access comments `@claude steward` or adds the `claude-pr-steward-watching` label. Once a developer has selected **Act on its own**, PR Steward also starts on that developer's pull requests in such a repository.